Before a custom column on a Canopy board is deleted, its issues are moved out, to Done in the test case. Such a column is created in Project Settings > Workflow, where it can also get a WIP (work in progress) limit, and its name can be edited inline with a click on its header on the board. Adding, renaming and deleting columns this way is what the board customization scenario in Canopy's `BUILD_PLAN.md` requires. That file belongs to the archived repository anthropics/riv2025-long-horizon-coding-agent-demo.